**A subagent in my `claude -p` run starts a slow command, and the whole run exits successfully before the command is done. How do I give it more time?**

When a subagent's long command reaches its timeout, it moves to the background, and the Claude Code run can then exit with code 0 before the command finishes. Raise the default command timeout above the command's run time with `BASH_DEFAULT_TIMEOUT_MS`, in milliseconds. For five minutes:

```bash
BASH_DEFAULT_TIMEOUT_MS=300000 claude -p "<prompt>"
```

If a background subagent's command takes more than 10 minutes, that isn't enough on its own. Also raise the 10-minute cap on background work with `CLAUDE_CODE_PRINT_BG_WAIT_CEILING_MS`.